# How to list the IAM permissions an application needs on Claude Platform on AWS

An application's API calls on Claude Platform on AWS translate into AWS IAM actions. This procedure works through a deployment tool that manages files, skills, agents and batches.

**Step 1: write the workspace ARN.** An ARN is an Amazon Resource Name, and a workspace's follows this template:

```text
arn:aws:aws-external-anthropic:{region}:{account-id}:workspace/{workspace-id}
```

Always fill in `{region}` with the workspace's bound region. For `{workspace-id}`, reuse the `wrkspc_...` value that the tool sends in its `anthropic-workspace-id` header.

**Step 2: match each route to its action.**

| Route | Action |
| --- | --- |
| `POST /v1/files` | `CreateFile` |
| `GET /v1/files` | `ListFiles` |
| `GET /v1/files/{id}` and `/content` | `GetFile` |
| `DELETE /v1/files/{id}` | `DeleteFile` |
| `POST /v1/skills` | `CreateSkill` |
| `GET /v1/skills` | `ListSkills` |
| `GET /v1/skills/{id}`, `/versions`, `/versions/{version}`, `/versions/{version}/content` | `GetSkill` |
| `POST /v1/skills/{id}/versions` | `UpdateSkill` |
| `DELETE /v1/skills/{id}` | `DeleteSkill` |
| `POST /v1/agents` | `CreateAgent` |
| `GET /v1/agents` | `ListAgents` |
| `GET /v1/agents/{id}` and `/versions` | `GetAgent` |
| `POST /v1/agents/{id}` | `UpdateAgent` |
| `POST /v1/agents/{id}/archive` | `ArchiveAgent` |
| `POST /v1/messages/batches` | `CreateBatchInference` |
| `GET /v1/messages/batches` | `ListBatchInferences` |
| `GET /v1/messages/batches/{id}` and `/results` | `GetBatchInference` |
| `POST /v1/messages/batches/{id}/cancel` | `CancelBatchInference` |
| `DELETE /v1/messages/batches/{id}` | `DeleteBatchInference` |

**Step 3: keep only the rows the tool calls,** and prefix each action with `aws-external-anthropic:`.

**Step 4: check the read grants.** `GetFile` and `GetSkill` each authorize content download as well as metadata, so even a read-only principal can retrieve file and skill bytes.